**Q: The srt network filters on Windows are installed machine-wide, so I assume they'll interfere with my browser and other programs too. Right?**

They won't. The BLOCK filter that Anthropic Sandbox Runtime (srt) installs in the Windows Filtering Platform (WFP) is keyed on the `srt-sandbox` account alone, so no other process on the machine is restricted.

Keying on that account has limits in the alpha Windows support. The filtering engine attributes a connect to the token that was in effect when its socket was created. A sandboxed thread that puts a different token on itself before creating a socket is therefore not recognised as `srt-sandbox`. Traffic that a system service carries on the sandboxed process's behalf is not matched by the filters either.